**`xhigh` and `max` don't guarantee thinking on every request**

`xhigh` and `max` are effort levels in the Claude API, and neither ensures a thinking block on each request of a tool loop. A request whose only job is to process tool results can skip thinking at these levels, just as it can at any other. Most of the reasoning typically comes in the first request after user input. This describes thinking with tool use on supported models such as Claude Opus 5.6.